The flexible schema approach is a structured data extraction technique taught in the Claude Academy course "Claude with Amazon Bedrock." It replaces the detailed JSON schema that each extraction task would normally need with one generic tool named `to_json`, which accepts any object structure. The fields you actually want are described in the prompt, and Claude is told to call `to_json` with data in that shape. The trade-off is quality: results are not quite as good as those from a dedicated schema written for the specific task.